**Is a bucket name enough to identify a Cloud Storage bucket in the Claude API's Google data controls objects?**

No, the beta Data Controls API for Google-managed projects names a bucket by two strings, the project that holds it and its own name:

- `bucket_name: string` is the bucket's Cloud Storage name.
- `project_number: string` is the number of the Google Cloud project that holds the bucket, written in decimal.

Two object types share this shape: `BetaGoogleManagedProjectBucketReference` and `BetaGoogleManagedProjectEffectiveBucket`. Note that `project_number` is typed as a string even though its value is a decimal number, and that it refers to the project holding the bucket.